`commits_by_claude_code` and `pull_requests_by_claude_code` are fields of the `core_metrics` object in the Claude Code Analytics API, an Admin API. The first counts git commits created through Claude Code's commit functionality. The second counts pull requests created through Claude Code's PR functionality. In the example below, the record reports twelve commits and two pull requests:

```json
"commits_by_claude_code": 12,
"pull_requests_by_claude_code": 2
```